Once a quarter, a community garden's volunteer app asks Claude to update its planting charts. The first run worked, but three months later the same request returns an error, and retrying changes nothing. The app saved a container ID from the first response and still sends it.

Containers for the Claude API's code execution tool, the sandboxes in which Claude runs commands and keeps files, expire 30 days after creation. An expired container can't be reused. Requests that reference it return an error instead of restoring it, which is why identical retries keep failing.

To recover, send the request again without the `container` parameter, which provides a new container. The new response's `container` object holds a fresh `id` to save for follow-up requests. Since quarterly runs are more than 30 days apart, the app should begin each quarter without the parameter and supply the planting data again.